A PHP developer at a craft-beer subscription shop wants to store an identifier with each successful Claude API reply that becomes a newsletter blurb. A colleague's Python script reads it straight off the returned message, but the PHP message has no such thing.

The request ID, sent in every response's `request-id` header, sits on top-level response objects in only three SDKs: Python and TypeScript as `_request_id`, and Rust as `request_id()`. Four others expose it through a raw-response accessor:

- PHP: `->raw`
- C#: `WithRawResponse`
- Go: `option.WithResponseInto()`
- Java: `.withRawResponse()`

Ruby is the remaining case. Its SDK uses middleware, both for the request ID and for any other response header. The shop's developer makes the call through `->raw` and takes the ID from there.